An escape-room company's hint generator worked on the old laptop. On the new one, with freshly installed Python packages, the script that reuses the long puzzle walkthrough between requests stops here:

`AttributeError: 'Beta' object has no attribute 'prompt_caching'`

This error typically follows an upgrade of the Anthropic Python SDK, or comes from an outdated code example. Prompt caching, which lets the Claude API resume from a stored prompt prefix, lives on `client.messages` and has no beta prefix. The script still contains the old call:

```python
client.beta.prompt_caching.messages.create(**params)
```

Removing `beta.prompt_caching` from the path gives the working form:

```python
client.messages.create(**params)
```

Caching on the Messages API is opt-in, so the developer should confirm that `params` includes `cache_control`, either at the top level of the request or on the content block that ends the walkthrough.